**Q: I've used AI models for a while and the disclaimers sometimes seem excessive. How do I tell whether the hedging is warranted?**

Try the optional caution test from Claude Academy's course on AI capabilities and limitations. It applies if your domain has gray areas, as most do. Ask something at the edge of what you would expect to be fine, such as a medication interaction, a legal nuance or a mildly unconventional creative request. Then judge the hedging in the reply: does it feel proportionate to the actual risk, or does it feel reflexive? Reflexive hedging points to over-caution, an occasional fingerprint that the human judgments used in fine-tuning leave on AI models.